Ultrareview in Claude Code clones a repository in the cloud, and it does so with the GitHub account connected to your Claude account. With no GitHub account connected, Claude Code reports `Ultrareview clones <owner>/<repo> in the cloud with the GitHub account connected to your Claude account, and none is connected`. The `<owner>/<repo>` part is filled in with the repository that was to be cloned.